**Our custom Claude Approvals classifier is eating usage credits. What are my options?**

You have four levers for a `repo/` classifier in Claude Approvals (public beta, Team and Enterprise plans):

1. **Cap one run.** Add `budget: { cost: 5 }` to the classifier's `def.yml`. The run stops when estimated spend hits that many US dollars, though the bill can be higher.
2. **Cap the month.** Someone with an Owner role sets a spend limit for classifier runs at **Organization settings > Usage**.
3. **Pick a lower-cost model.** Change `model` in `def.yml`, for example from `opus` to `sonnet`.
4. **Start fewer runs.** Put your edits to `def.yml` and `prompt.md` in one pull request, since each merged edit makes the classifier run again at every open pull request's next evaluation.